Adding context to an instruction is a prompting technique for current Claude models, including Claude 4.6 and later models and Claude Haiku 4.5. The developer writes the motivation next to the rule and explains why the requested behavior is important. That explanation gives Claude more information about the developer's goals, which helps it deliver more targeted responses. Claude can also generalize from the explanation. The technique needs no API parameter, since the reason is ordinary text in the prompt.